A developer at a legal-drafting software company has been asked to find out which law-firm customers qualify for zero data retention (ZDR). Her plan is to post whatever reference file she receives in a company-wide channel, where the sales team could also mine it for leads.

The reference she needs on Claude Platform is Anthropic's ZDR eligibility list for end customers, meaning her company's own customers. Anthropic publishes it as a series of versions. Every version is one complete CSV file and has its own ID beginning with `elst_`, such as `elst_011CZkZEw1jJdr7oATSiWoB2`.

Her sharing plan is not allowed. The list is confidential under her company's Agreement with Anthropic. It may be used only to check eligibility, which rules out sales prospecting, and it may be shared only with the people inside her organization who need to see it to do that checking.